**What's the odd `loop:` prefix in TypeScript code that follows Managed Agents workflow runs? The Python version has nothing like it.**

It's a statement label. A plain `break` inside `switch (event.type)` leaves only the `switch`, so reading moves on to the next event. Labeling the `for await` lets the finishing cases exit the whole loop over the Claude Managed Agents (beta) session stream:

```typescript
loop: for await (const event of stream) {
  switch (event.type) {
    case "session.status_idle":
      if (openRuns.size === 0 && event.stop_reason.type === "end_turn") break loop;
      break;
    case "session.status_terminated":
      break loop;
  }
}
```

`openRuns` holds the IDs of runs not yet ended. Python needs no label, because `break` inside `match event.type` already leaves the enclosing `for` loop.